An administrator who publishes an MCP allowlist for Claude Code may find that users add their own entries to it. That happens because the first step of server evaluation pools `allowedMcpServers` entries from all settings scopes into a single list. To make the managed allowlist the only one that applies, the administrator places this key in managed settings:

```json
{ "allowManagedMcpServersOnly": true }
```

From then on, an allowlist written anywhere other than managed settings has no effect. The key has to be in managed settings for this to hold.